**Resume** is the button that brings back an agent paused by risk detection, the review of agent sessions for risks in self-hosted Claude Managed Agents. An administrator clicks it on the agent's own page in the console. Resuming doesn't exempt the agent from later pauses, because the next check can pause it again.